**VTT and SRT formatting in the Zoom plugin's RTMS transcript example**

`formatVttTimestamp` and `formatSrtTimestamp` are the timestamp helpers in the multi-format transcript example of the Zoom plugin's RTMS skill. The first yields HH:MM:SS.mmm; the second reuses that string with the period replaced by a comma. The VTT file starts with the header `WEBVTT\n\n`. Each SRT cue, one timed caption entry, is preceded by an index that begins at 1 and increments. In both formats, ` --> ` separates start time from end time.

```javascript
function formatSrtTimestamp(ms) {
  return formatVttTimestamp(ms).replace('.', ',');
}

fs.writeFileSync(`${baseDir}/transcript.vtt`, 'WEBVTT\n\n');
let srtIndex = 1;

const vttLine = `${formatVttTimestamp(relative)} --> ${formatVttTimestamp(endTime)}\n${userName}: ${text}\n\n`;
const srtLine = `${srtIndex++}\n${formatSrtTimestamp(relative)} --> ${formatSrtTimestamp(endTime)}\n${userName}: ${text}\n\n`;
```